Two paths in the anthropics/healthcare repository end in `servers/`, and they serve different roles. The one at the repository root is for standalone, customer-hosted MCP (Model Context Protocol) servers, and its README says "Nothing here yet." The other, `plugins/healthcare/servers/`, sits inside the healthcare plugin. Anyone looking for the FHIR connector finds it at that second path, because it is delivered as part of the plugin bundle.